**Q: Any reasonably recent iPhone should handle Claude's widgets, I figure. Or is there a minimum version?**

There is a minimum, so check the operating system version instead of assuming. Claude's Home Screen widgets require iOS 26.4 or later, or Android 12 or later, according to Anthropic's December 14, 2026 announcement. If your device qualifies, getting started takes two steps: update the Claude app, then ask Claude to make a Home Screen widget. The feature launched in beta on the Pro, Max, and Ultra plans. Anthropic's Help Center has articles for iOS and for Android with more information.